Before a Friday release, the lead on a warehouse-operations assistant asks what could actually fail when the service moves from Claude Fable 5.1 to Claude Fable 5.2. Four changes can break Messages API code, and each maps to a search of the codebase.

1. **Edited history.** Failing the prefix check, which catches edits to earlier turns, returns a 400 error. Look for code that rewrites `system`, `tools` or past messages.
2. **Model switching.** Claude Fable 5.1 can't read thinking blocks from Claude Fable 5.2, so inspect routers, retries and fallbacks.
3. **Computer use.** The earlier tool, `computer_20251124`, returns a 400 error on every platform except Amazon Bedrock.
4. **Advisor pairing.** With the advisor tool (beta), a Claude Fable 5.2 executor, the model running the request, accepts only Claude Fable 5.2 or Claude Mythos 5.2 as its advisor.

Apart from these, the migration is mostly drop-in.